Nobody else seems to have noticed. A ham-radio club's log analyzer broke after a minor update of its Claude library, yet the club's programmer finds no outcry anywhere. His script leans on the library in a way few people would.

This can happen under the versioning policy of the Anthropic Python SDK. The `anthropic` package generally follows SemVer (semantic versioning), but a backward-incompatible change may land in a minor release when it isn't expected to impact the vast majority of users in practice. An unusual setup can fall outside that majority. The same allowance covers type-only changes and changes to undocumented internals. For a project like his, a minor upgrade deserves a test run before it goes live. Printing the running version pins down which release he is debugging:

```python
import anthropic

print(anthropic.__version__)
```